While auditing technical debt in a hotel-review summarizer, Anselm lists every place where the code tells Claude "reason for up to this many tokens". He has to decide whether the pattern can stay and which models will accept it.

The pattern is extended thinking on the Claude API: a fixed thinking budget set with `budget_tokens`. It is deprecated and meant for earlier Claude models where adaptive thinking isn't available. These models support it:

- `claude-haiku-4-5-20251001`
- `claude-opus-4-5-20251101`
- `claude-sonnet-4-6`
- `claude-opus-4-6`
- `claude-mythos-preview`

A model without extended thinking rejects such a request with a 400 `invalid_request_error`. Anselm can keep `budget_tokens` where adaptive thinking isn't available, and he should plan to move the other requests to adaptive thinking and effort.